# Decision guide: which activity type tracks a Claude Code or Claude Desktop setup change?

The Compliance API's `GET /v1/compliance/activities` endpoint separates setup changes by whose data changed. Choose the `activity_types[]` value from the question being asked.

## The change affects the team in Claude Code

| Question | Type |
|---|---|
| Was team memory shared with the organization updated? | `claude_code_team_memory_updated` |
| Was an RBAC (role-based access control) group added to or removed from the team-memory ACL (access control list)? | `claude_code_team_memory_acl_updated` |
| Was a team onboarding guide created, updated or deleted? | `claude_code_team_onboarding_guide_updated` |
| Was all of the organization's Claude Code usage data deleted from its usage analytics? | `claude_code_usage_data_deleted` |

## The change affects one user's Claude Code data on Anthropic servers

| Question | Type |
|---|---|
| Was synced private memory updated or deleted? | `claude_code_user_memory_updated` |
| Were synced settings updated or deleted? | `claude_code_user_settings_updated` |
| Did the plugins that are installed and enabled change? | `claude_code_user_plugins_updated` |
| Did the plugin marketplace selections change? | `claude_code_user_marketplaces_updated` |

## The change affects members' Claude Desktop apps

Use `claude_desktop_deployment_configuration_updated`. It is written when an administrator creates or replaces the organization's deployment configuration, the setup that names the inference provider for members' desktop apps and the desktop policies that apply.

This event can answer what provider, status and version resulted, which endpoint settings changed and which host names they pointed at before and after. It also identifies changed settings that run or read something on members' machines, and changed non-URL provider, project, account or client settings. It cannot supply the configuration content, which is not recorded.